**Q: We quieted our Claude Opus 5 agent and overshot, and now users think it has stalled. Does getting more updates back take a different technique?**

No, the lever that reduced the narration also increases it. To tune progress updates down on Claude Opus 5, you describe the cadence and shape you want. To tune them up, or to give them a different style, you state explicitly what an update should look like and supply examples.

For your case, you might ask for a short note as each stage of the task completes, then paste in two or three sample updates written in the voice you like. Phrase the guidance positively: examples of the desired communication style tend to be more effective than instructions listing what the model should not do.